**Keeping the manifest and components apart in a Claude Code plugin**

In a Claude Code plugin, skills and other components live at the top level of the plugin's own directory, the plugin root, while the manifest gets a folder to itself. For a plugin called `my-first-plugin`, the two paths look like this:

```text
my-first-plugin/skills/hello/SKILL.md
my-first-plugin/.claude-plugin/plugin.json
```

Running `mkdir -p my-first-plugin/.claude-plugin` creates the manifest's home. That folder, reserved for `plugin.json` alone, is `.claude-plugin/`.